**`CLAUDE_STREAM_FIRST_BYTE_TIMEOUT_MS` in Claude Code**

`CLAUDE_STREAM_FIRST_BYTE_TIMEOUT_MS` sets Claude Code's first-byte deadline, the timer that aborts a streaming request when no response headers arrive after it is sent. The deadline is opt-in for a Claude apps gateway session, and setting this variable is how it gets turned on there. On another connection where the deadline runs, such as the direct Anthropic API, leaving the variable unset means that the watchdog variables `CLAUDE_STREAM_IDLE_TIMEOUT_MS` and `CLAUDE_BYTE_STREAM_IDLE_TIMEOUT_MS` change the deadline too.

```bash
export CLAUDE_STREAM_FIRST_BYTE_TIMEOUT_MS=180000
```